# Test plan for an assistant that has code execution enabled

**System under test.** A Python service calls the Messages API with `claude-opus-5-6` and the `code_execution_20250825` tool, which lets Claude run Bash commands and handle files in a sandbox.

**Observable signal.** A `server_tool_use` block in `response.content` shows a command that Claude ran. Such blocks are interleaved with their tool result blocks and followed by Claude's text.

| Test prompt | Category | Expected behavior |
|---|---|---|
| "Multiply 982451653 by 57885161" | Large-number math | Runs code |
| "Simulate a queue with three servers" | Simulation | Runs code |
| "Execute this sorting algorithm" | Explicit request | Runs code |
| "Plot these monthly totals" | Visualization | Runs code |
| "What is 7 times 8?" | Simple arithmetic | Direct answer |
| "How many centimeters in a meter?" | Simple unit conversion | Direct answer |
| "Write a haiku about rain" | Creative | Direct answer |

Multi-step or precision-sensitive math, data analysis and file parsing belong in the first group. Factual questions, conversation, well-known math facts and simple translations belong in the second. For a prompt that sits between the groups, add an explicit instruction such as "run code to verify this" before asserting that code ran.

**File assertion.** The plotting test should ask for a saved file and confirm that one came back. Files that Claude saves to its output directory are listed by ID in the tool result:

```python
ids = []
for item in response.content:
    if item.type == "bash_code_execution_tool_result":
        if item.content.type == "bash_code_execution_result":
            ids += [block.file_id for block in item.content.content]
assert ids
```